**Decision guide: does Entendre match your accounting task in Claude?**

These questions compare a task with the claims on Entendre's page in Anthropic's Claude marketplace.

**Do you want to look at your books from a chat?** Entendre's listing says a user can browse accounts, query transactions and review balances. The connection runs from Claude to Entendre's Unified API, the programming interface through which Claude reaches the accounting data, and the listing describes the work as happening in a single conversation.

**Does the job involve recording or organizing, and not only reading?** Classifying activity and creating journal entries (the records of transactions in the books) are both listed. So is keeping the general ledger, a company's main accounting record, in sync.

**Is reporting the goal?** Generating reports is among the listed capabilities, and reporting is half of the tagline: "Manage accounting and reporting with agents."

**Are you trying to avoid moving between applications?** The listing claims that these tasks can be done "without exporting data or switching tools." Someone who wants to check a balance, classify some activity and then produce a report would, by Entendre's description, stay in one conversation with Claude for all three steps.

**Do you need to know which tools come with it?** Three are named on the page: `execute_code`, `list_directory` and `read_file`.

If the task fits one of these descriptions, the Entendre listing is at claude.com/marketplace/plugins/entendre, where an "Add to Claude" link opens in a new tab.